**Q: Just made a Console Admin API key. Can I close this dialog and grab the value tomorrow when I wire up the job?**

Copy it before you close anything. The Claude Console shows the full secret of a Console Admin API key only once, at the moment the key is created, so it won't be there to read tomorrow. Put it in your secrets manager now and let the job take it from there.

You can recognize the value by its prefix, `sk-ant-admin01-`. Handle it carefully: the key has no scopes, and a program that holds it can manage the Claude Console organization it was created in through the Admin API and related APIs.